Three tools stand behind one Claude marketplace plugin's search for businesses in France: `search_businesses`, `search_businessesId_by_name` and `get_business_details_and_phone`. Going by their names, the first searches for businesses, the second looks up a business ID from a name, and the third retrieves a business's details and phone number. All three belong to pagesjaunes, the plugin for finding the right local professional in France.